The `tool_choice` parameter (`toolChoice` in Java and PHP, `ToolChoice` in C# and Go) is limited to two types on Claude Opus 5.6: `auto`, which is the default, and `none`. Neither forces a tool call. A Messages API request to `claude-opus-5-6` that uses another type can return a 400 error. When an application wants the model to use a tool, it should ask for the call in the prompt and leave the type at `auto`.